It's Thursday, and Marcus has used up his weekly Claude allowance while building lesson materials for a new course. The materials are due Friday morning. He considers finishing the remaining units by hand, since waiting for the allowance to refresh may take too long.

Marcus subscribes to the Claude Ultra plan, which has a weekly usage limit that applies across all models and a separate weekly limit for Fable. One thing can help him here: a limit reset. An Ultra subscriber who has a limit reset can use it to put their weekly usage limits back to full.

The option depends on actually having one. If Marcus has a limit reset, he can use it now and continue the course materials with his weekly limits restored. If he doesn't have one, this route isn't open to him.